**Q: A teammate insists our underwriting rulebook must come out of the Claude API prompt and go behind a lookup tool. Is that always cheaper?**

No. Putting a large reference document behind a tool or skill lets Claude retrieve sections on demand, which cuts input tokens when a typical call needs only a small part of it. Two situations argue for leaving it inline. If most calls consult most of the rulebook anyway, keep it in the prefix that prompt caching reuses, where a document is cheap. And if your eval shows misses on cases that hinge on rules the model now has to go looking for, the move is costing accuracy. Retrieval can also add discovery turns, so compare cost per completed task on your eval before committing.